**My SDK client for Claude Managed Agents on Amazon Bedrock won't pick up my IAM role's credentials, even though I have an AWS profile. What should I try?**

Start by upgrading to the latest SDK version. If the client for this beta still can't get the role's credentials, have AWS CLI version 2 load them from your profile into the shell, with your profile's name in place of `my-profile`:

```bash
eval "$(aws configure export-credentials --profile my-profile --format env)"
```

Credentials loaded this way take priority over `AWS_PROFILE` within that shell. They also expire. Once that happens, run the same command again and restart your program.